# Code review: a Claude Code keybindings change that only half frees Ctrl+X

A teammate wants Ctrl+X alone to insert a newline in Claude Code's chat input, and wants the default Ctrl+S shortcut removed. This is the proposed `~/.claude/keybindings.json`:

```json
{
  "bindings": [
    {
      "context": "Chat",
      "bindings": {
        "ctrl+s": null,
        "ctrl+x ctrl+e": null,
        "ctrl+x ctrl+b": null,
        "ctrl+x": "chat:newline"
      }
    }
  ]
}
```

**`"ctrl+s": null` is correct.** Giving a keystroke `null` in place of an action removes the default shortcut, here in the `Chat` context, which is the main chat input area.

**`"ctrl+x ctrl+e": null` is valid but not enough.** A chord is a sequence of keystrokes separated by spaces, and `null` unbinds chords too. However, `Chat` defines eleven default chords that start with `ctrl+x`, and this line removes one. With the others still bound, pressing Ctrl+X keeps entering chord-wait mode.

**`"ctrl+x ctrl+b": null` sits in the wrong block.** That chord belongs to the `Task` context, which applies while a task is running in the foreground. A chord has to be unbound in the context that defines it, because any active context with a chord on the prefix keeps that prefix reserved. Move it to its own block:

```json
{ "context": "Task", "bindings": { "ctrl+x ctrl+b": null } }
```

**`"ctrl+x": "chat:newline"` is the right final line.** The prefix is free for single-key use once all of its chords are gone. Before approval, the file needs a block for each of `Task`, `PermissionPrompt`, `DiffPanel`, `Pane`, `PaneField` and `Chat`, with every default `ctrl+x` chord of that context set to `null`.